A vice president has just won the mandate to sell a family-owned manufacturer. Her next job is the long document that describes the company, and she would like a first draft to edit in place of a blank page.

The document is a Confidential Information Memorandum, or CIM. The Investment Banking Plugin, part of Anthropic's `anthropics/financial-services` repository, drafts one with `/cim [company]`:

```
/cim Target
```

She puts the manufacturer's name where `Target` appears. The command generates a full CIM document with four named parts: an executive summary, a business overview, a financial analysis and market positioning. It differs from the plugin's `/teaser [company]` command, which produces only an anonymous single page. The CIM comes out as a draft, and the repository states that such work product is meant for review by a qualified professional.